A contributor opened a Model Context Protocol (MCP) proposal as an upstream PR months ago, and it has a number and a long comment thread. Hearing that the process changed, she prepares to close it and file it again in a Working Group's repository.

Under the transition rules of SEP-3398, an MCP process proposal accepted 2026-10-14, she can leave it where it is. Existing upstream SEP PRs stay valid and keep their numbers, discussions, and completed decisions, and recreating them in a Working Group repository is unnecessary. Two steps are required before the next formal review: obtain sponsorship from a Working Group or the Core Maintainer group, and enter the SEP review queue. A proposal that was already accepted keeps its acceptance, but it must still meet the release-readiness requirements.